During a group problem session, an instructor walks between tables and hears mostly from the confident students. She suspects some quiet groups are lost but cannot tell which ones.

Pensive's Claude-powered platform, an AI teaching assistant for higher education, gives instructors that view. Co-founder Yoonseok Yang said, “Pensive allows instructors to see each group’s activity and where they’re getting stuck.” He added, “This enables targeted intervention exactly where students need assistance.” According to Pensive's Claude case study, this visibility helps instructors identify struggling students who might otherwise remain silent and focus their teaching energy where it matters most. In a course using Pensive, the instructor could check each group's activity and go to the table that is stuck, whether or not anyone there has raised a hand.